# Glossary for the Claude Tag Bundles API

These entries cover the Claude Tag API, a beta feature for Claude Enterprise organizations only.

**Bundle.** A set of access with a name. Connectors, repositories, plugins, credentials, and domains are examples of what it holds, and it may include instructions for Claude. Its ID starts with `capp_`.

**Bundle object.** The API's representation of a Bundle. Its `type` is `"bundle"`, and it also has `id`, `display_name`, `description`, `instructions`, `created_at`, and `updated_at`. A Bundle whose `display_name` is "Support tools" might have the `instructions` "Check the support runbooks before you answer a customer question."

**Bundle target.** One attachment of a Bundle to a Slack channel or workspace, through which Claude can work with a team's tools in that place. Its ID starts with `btgt_`. A Bundle attached to two channels has two Bundle targets.

**Attach response.** The Bundle target that the API returns when a Bundle is attached. For a channel it has four fields: `type`, set to `"slack_channel"`, plus `id`, `slack_channel_id`, and `created_at`.

**Channel ID.** A value beginning with `slch_` that identifies a Slack channel in the Claude Tag API. Slack's own ID for the channel is a different value.

**Workspace ID.** A value beginning with `slws_` that identifies a Slack workspace. Attaching a Bundle there reaches both public and private channels, which matters because sensitive Bundles belong only on private channels.

**Detach.** To remove one attachment. The request takes a pair of IDs: the `id` of the Bundle target and the ID of the Bundle.